**Agents and subagents in Claude Code, versions 2.1.113 to 2.1.117**

Claude Code, Anthropic's agentic coding tool for the terminal, can run an agent in two positions. A subagent works under the main session, while an agent started with the `--agent` flag runs on the main thread itself. An agent definition carries frontmatter, a block of settings at the top of its file, and two releases widened which of those settings take effect on the main thread. Version 2.1.116 made the frontmatter `hooks:` entries fire for an agent launched through `--agent`. Version 2.1.117 followed by loading the frontmatter `mcpServers`, the agent's MCP (Model Context Protocol) servers, for the same kind of session.

```bash
claude --agent <name>
```

Subagents changed in two ways over these releases. Before version 2.1.113, a subagent that stalled mid-stream could hang silently. From that version, it fails with a clear error after 10 minutes. The same release let Esc cancel pending wakeups of the `/loop` command and labelled each wakeup "Claude resuming /loop wakeup".

Version 2.1.117 then opened forked subagents to external builds. They are enabled by setting an environment variable:

```bash
CLAUDE_CODE_FORK_SUBAGENT=1 claude
```

That release also moved one default. For Pro and Max subscribers using Opus 4.6 or Sonnet 4.6, the default effort level became `high`, where it had previously been `medium`. The changelog entry names only those two plans and those two models.